**iq_coaching:read and iq_coaching:read:admin**

`iq_coaching:read` and `iq_coaching:read:admin` are Zoom IQ scopes among Zoom's classic OAuth scopes. The first is described as "View your coaching information" and the second as "View all coaching information". In the Zoom plugin's scopes reference in anthropics/knowledge-work-plugins, each lists the same API in two versions: Get conversation scorecards and Get conversation scorecards [Deprecated].